**Can a projected Kubernetes token cover my EC2 batch job too?**

*Our EKS pods could use Kubernetes projected tokens to reach the Claude API, and I hear that's less setup. Plan: do the same for the batch job on a plain EC2 instance. Any problem?*

Yes, the EC2 job can't use it. With Workload Identity Federation to the Claude API, the Kubernetes projected-token path works only inside a pod. For your EKS pods it is a valid alternative to calling AWS STS `GetWebIdentityToken`, and you heard correctly that it takes fewer configuration steps. A process on a plain EC2 instance isn't in a pod, so it needs the STS path. That path is the recommended one, and it works for Lambda, EC2, ECS, and EKS alike.